**Q: Why bother with a demo in the middle of onboarding? Seems like an extra step.**

In Anthropic's Small Business plugin, the smb-onboard skill calls this demo the prove-value step: a real run with a tool the owner has just connected. The skill's gotchas file gives two reasons for it. The step is what makes the owner trust that the setup is worth completing, and it is what distinguishes the skill from a form-filling exercise. The file also describes the cost of leaving it out. If Claude goes straight from a connection to the interview, with something like "Great, QuickBooks is connected! Now let me ask you a few questions about your business," the "aha" moment never lands, and the owner leaves not knowing what they just enabled.